The Issue Auto-Triage and Labeling workflow is one of the ready-to-use examples in the Claude Code Action solutions guide (`docs/solutions.md` in the anthropics/claude-code-action repository). It categorizes and prioritizes new GitHub issues automatically. The workflow runs when an issue is opened, grants its job two permissions, and calls the action at version `v1`. Its expected output is a set of issues that have been labeled and categorized without manual sorting.

```yaml
name: Issue Triage
on:
  issues:
    types: [opened]

jobs:
  triage:
    runs-on: ubuntu-latest
    permissions:
      issues: write
      id-token: write
    steps:
      - uses: actions/checkout@v4
      - uses: anthropics/claude-code-action@v1
```